The `dpa-review` skill, from Anthropic's claude-for-legal repository, sets a citation standard for research on international data transfers in a Data Processing Agreement. Claude is told to cite primary sources with pinpoint cites, and the skill lists regulation, Commission decision, regulator guidance and controlling case law as such sources. Claude must also verify that they are current and flag uncertainty for attorney verification. The skill's stated reason is that adequacy decisions, versions of the Standard Contractual Clauses and required supplementary measures change through new Commission decisions, court rulings and regulator guidance.